Before seeing a client he last met in the spring, a solo planner tries to remember what she said about her daughter's wedding and what he promised to look into. His client records sit in one system, and the details captured from their conversations sit in another.

Two connectors in Anthropic's Claude for Financial Advisors cover these two kinds of information. Connectors let Claude access the tools an advisor already uses. The Wealthbox connector links Claude to client records and meeting history, which supports onboarding, meeting prep and follow-up. The Zocks connector draws on Zocks, the AI meeting assistant for financial advisors, and brings Claude the client intelligence Zocks captures from conversations, including profiles, goals, life events and commitments.

A wedding is a life event and his promise is a commitment, so both are the kind of detail Zocks captures. Wealthbox supplies the client record and meeting history.